**Asking for values versus sending someone to the browser**

Nadia is designing a planning server for Claude Code that needs two things from its users: a name and deadline for each new project, and a sign-in that happens on a website. Her first draft has a tool return text saying "please tell me the due date".

Elicitation in the Model Context Protocol (MCP) fits better, since it lets a server request input from the user mid-task. Claude Code handles two modes:

* **Form mode**: Claude Code shows a dialog with fields that the server defines, such as a project name and a due date. The user fills them in and submits.
* **URL mode**: Claude Code asks whether to open a link in the browser. Servers use it for a flow that finishes outside the terminal, such as sign-in.

Nadia uses form mode for the project details and URL mode for the sign-in.